**Enabling skill scanning and deciding which roles it covers**

To have Claude check third-party skills and plugins for malicious content across an Enterprise organization, open the "Policy" tab of Organization settings > Plugins & skills and switch the scanning setting on there. Where custom roles are in use, the scope can be refined by enabling a capability on each role that should have access to scanning. The organization setting and the role capability share one name: **Skill and plugin security scanning**. Organizations using customer-managed encryption keys, zero data retention, or HIPAA configurations can't use it.